**Q: My API's pagination is losing records with no error at all. Can Claude help before I even know where to look?**

Anthropic's October 2025 article "Fix software bugs faster with Claude" covers this case under identifying failure modes early, which means asking Claude for the scenarios that trigger specific errors such as timeouts, rate limiting or missing fields. Its example prompt is "What could cause pagination to silently drop results in this API call?" According to the article, which names Claude Sonnet 4.5 as the model providing analysis in Claude.ai, Claude outlines common culprits like cursor mishandling, connection limits and race conditions. You then have a focused set of issues to investigate.